**The feature flag behind Claude Code's advisor**

The advisor, Claude Code's deprecated tool for consulting a second model, needs a feature flag fetched from Anthropic, unless the session is on Claude Platform on AWS or Claude Models on Google Cloud (Anthropic managed). A session with a variable that turns fetching off, such as `DISABLE_TELEMETRY`, does not have that flag. To use the advisor on the Anthropic API without it, set this environment variable, which requires Claude Code v2.1.353 or later:

```
CLAUDE_CODE_ENABLE_DEPRECATED_ADVISOR=1
```